With a negotiation call in an hour, a procurement lawyer has four places where an AI vendor's promises do not clearly reach its suppliers. He can press hard on only some and wants to know which rank highest.

The flow-down test in the `vendor-ai-review` skill, found in Anthropic's claude-for-legal repository, ends by assigning a severity to each such gap. Flow-down means that the vendor's commitments also bind its model providers and subprocessors. The rule has two levels:

- 🔴 if the term is training-on-data or liability and there is no flow-down.
- 🟡 if the term is less sensitive or there is partial flow-down.

The rating depends on both the kind of term and how much flow-down exists. A contract that passes nothing down on training is 🔴, while one that passes the obligation down in part is 🟡.